**Q: We fixed our collector, but the Anthropic telemetry destination still shows an old error in Terraform. I'm guessing the error just sticks around after deliveries recover. Is that so, and how do I confirm we're healthy?**

Your guess is right. In the Anthropic Terraform provider's `anthropic_beta_telemetry_destination` data source, a later successful delivery doesn't clear `last_error` or `last_error_at` under `delivery_health.traces`. Those two fields always change together: `last_error` is the message for the most recent failed delivery, and `last_error_at` is the time of that failure.

To check for recovery, compare the timestamps. If `last_success_at`, the time of the most recent successful delivery, is later than `last_error_at`, a delivery has succeeded since the failure that `last_error` describes.